**Does the MCP Governance Working Group commit to publishing meeting notes, and is its Lead expected to stay in touch with the Core Maintainers?**

It sets targets for both in its six-month success criteria, due by 2027 Q2 (a date that assumes charter approval in November 2026). For notes, the GitHub Discussions category "Meeting Notes - Governance WG" is to be live, with notes posted from every monthly working session that is held. For contact with project leadership, the Lead is to attend the monthly meeting of Core Maintainers plus Working Group and Interest Group (WG/IG) leads at least 4 times. That meeting is where the Lead carries Model Context Protocol community concerns that need Core Maintainer attention.